Tomás has a Python function that looks up a payment by its ID. So far he has copied its output into prompts by hand, and he wants his agent to request a record on its own whenever it needs one.

Claude Managed Agents supports this with a custom tool, which the agent calls and the host application fulfils. The definition is a dict with four keys: `"type": "custom"`, a `name`, a `description` of what the tool does, and an `input_schema` written in JSON Schema. The Claude Cookbook's MongoDB fraud review agent declares its lookup this way:

```python
{
    "type": "custom",
    "name": "get_transaction",
    "description": "Fetch the full transaction record under review.",
    "input_schema": {
        "type": "object",
        "properties": {"transaction_id": {"type": "string"}},
        "required": ["transaction_id"],
    },
}
```

The dict only describes the tool. Tomás's function stays in his own process, runs when the call arrives, and returns JSON.